A property management startup uploaded a folder of lease-drafting instructions for Claude last year and revised it many times. The product has since been retired, and a developer is sketching a cleanup script that removes every revision one at a time before removing the bundle itself.

That loop is unnecessary. The bundle is a custom Agent Skill, an uploaded folder of instructions, scripts and resources managed through the Claude Skills API. Deleting a Skill also deletes all of its versions, so a single call in the Python SDK finishes the job:

```python
client = anthropic.Anthropic()

client.skills.delete(skill_id="skill_01AbCdEfGhIjKlMnOpQrStUv")
```

The same behavior calls for a check beforehand. If another application in the workspace still refers to an older version of this Skill, that version is removed by the same call.